Context Gathering, Stage 1 of the doc-coauthoring skill in Anthropic's anthropics/skills repository, has a defined exit condition. Sufficient context has been gathered when Claude's questions show understanding, which the skill describes as being able to ask about edge cases and trade-offs without needing basics explained. At that point Claude asks whether the user wants to provide more context or move on to drafting the document. A user with more to add is allowed to do so, and when they are ready the work proceeds to Stage 2, Refinement & Structure.